The usage dashboard jumped in mid-December, yet nobody at Wen's biotech company was working more. Wen tracks spending for a third-party (3P) Claude Desktop deployment, using the OpenTelemetry data that Claude Code emits, and his query reads one event per request.

Claude Desktop v19.39161.1 (2026-12-17) accounts for this kind of jump. It changed Claude Code's OpenTelemetry data on third-party deployments to count every billed reply, including stopped and retried ones, so totals could rise without more use.

The release also changed what a single event represents. Each try got its own `api_request` event, so a request that needed three tries appears as three events. Wen's query has to add up those `api_request` events to get the request's total. When he compares periods before and after the update, he should note that the counting differs between them.